Turning Markdown text into a new Zoom Docs document takes only one required value, a string called `content`. A caller can also name the document with `file_name` and choose a parent file or folder with `parent_id`; leaving out the latter sends the document to My Docs. On success, the response carries a `file_id` and a `file_link`. According to the Zoom plugin's tool reference, the Zoom Docs MCP tool for this runs under the scope `docs:write:import` and is called `create_file_with_content`.